Chen, a bioinformatics researcher, wrote a small shell script that he means to attach to Claude Code as a hook, a piece of event-driven automation. He would like to see what it does with realistic input while it is still a file on his laptop, before it becomes part of his plugin.

`test-hook.sh`, one of the utility scripts in the hook-development skill of the plugin-dev toolkit (anthropics/claude-plugins-official), tests an individual hook script with sample input before it is deployed to Claude Code. It takes options first, then the script, then a JSON file holding the test input:

```bash
./test-hook.sh [options] <hook-script> <test-input.json>
```

With his script saved as `my-hook.sh` and his sample in `test-input.json`, Chen runs:

```bash
./test-hook.sh my-hook.sh test-input.json
```

The README for these scripts gives a reason for the habit: testing hooks before deploying avoids breaking user workflows.